**Q: I built a skill on my office desktop and assumed it would follow my account. Now I'm signed in to Claude Desktop on my laptop and it's gone. We use Claude for Government. Is sync broken?**

Nothing is broken, because those skills don't travel with you automatically. In Claude Desktop for Claude for Government, a skill that you create or upload (a set of instructions Claude loads when a task matches it) is stored on the device where you added it. It's available only on that device unless you move it to another computer.

The skill you wrote lives on the office desktop. To use it on the laptop, you have to move it over to that computer yourself.